An insurance-claims triage agent keeps Claude's past reasoning in a cache with random eviction. Entries vanish from arbitrary turns, and a nightly job restores them from backup. Long claims keep losing reasoning that was never evicted.

Preserved thinking on the Claude API explains the loss. Each `thinking` block's `signature` records the conversation before it and the previous thinking block, and the API verifies that record on replay. This cache breaks it in two ways:

- **Eviction from the middle.** With blocks 1 to 5, removing block 3 invalidates every block after it, so 4 and 5 fail.
- **Restoring.** If block 1 was absent while blocks 6 and 7 were produced, putting it back invalidates 6 and 7.

The fix is to remove blocks only from the start (oldest first), from the end, or all of them, and to make every removal permanent.